`ant auth login --profile other-ws` creates a named profile, a separately stored sign-in, for a further workspace in the Claude Platform `ant` CLI. It is needed because the token from an interactive sign-in is scoped to one workspace at most.

```bash
ant auth login --profile other-ws
```

The command is interactive: you pick the other workspace in the browser. Passing `--workspace-id` with the workspace's ID selects it directly and skips that picker. Repeat the sign-in under a different profile name for each additional workspace.